# Configuration review: a draft Restricted profile for Claude Desktop on 3P

An administrator submitted this draft, based on the Restricted security profile for Claude Desktop on third-party (3P). Restricted is an example set of configuration keys for regulated environments that need to control what users can connect the app to while keeping Anthropic supportability. The fleet runs on a Claude apps gateway.

| Key | Draft value |
| - | - |
| `deploymentOrganizationUuid` | `<your-org-uuid>` |
| `deploymentMode` | `3p` |
| `disableDeploymentModeChooser` | `true` |
| `disableNonessentialTelemetry` | `true` |
| `disableNonessentialServices` | `true` |
| `isLocalDevMcpEnabled` | `false` |
| `isDesktopExtensionEnabled` | `false` |
| `allowedWorkspaceFolders` | `[{"path":"~/Documents/Claude"}]` |
| `allowedEgressHosts` | `["*.example.corp"]` |
| `otlpEndpoint` | `<your-collector>` |

**Matches the example.** Every row except `allowedWorkspaceFolders` carries the key and value that the Restricted profile uses. Adjust the placeholders and the example host pattern for your environment before rollout.

**Change requested: the egress key name.** On a Claude apps gateway, write this key as `coworkEgressAllowedHosts`, its earlier name. The earlier name is also the one to use before Claude Desktop 19.28495.0.

**Change requested: the folder list.** The draft omits `~/Claude/Projects`, where Claude Desktop keeps project files by default. Both the Restricted and the Locked down profile use:

```
[{"path":"~/Documents/Claude"},{"path":"~/Claude/Projects"}]
```

With only `~/Documents/Claude` allowed, Claude Desktop 20.24353.0 or later keeps project files in the Documents folder, and a personal iCloud or OneDrive account can sync that folder.

**Limit of the fix.** Adding the path does not apply to every project. A project that already has files in Documents goes on using that folder. New projects do the same for a user whose **Storage folder** is `~/Documents/Claude`.